**Q: I'm fairly new to this. A colleague said to hook up the GitHub MCP server so Claude Code can work with GitHub, but my company runs GitHub Enterprise Server. What should I use?**

The GitHub MCP server does not work with GitHub Enterprise Server (GHES) instances. For a Claude Code session running on your own machine, the workaround is the `gh` CLI, GitHub's command-line tool, configured for your GHES host. Authenticate first, substituting your company's hostname:

```bash
gh auth login --hostname github.example.com
```

After you authenticate, Claude can use `gh` commands in that session. The workaround is meant for sessions on your own machine, where you ran the login. Claude Code's GHES support is available for Team and Enterprise plans.